# How to show a "reading page" status in a streaming chat interface

When a streamed Messages API request includes web fetch, the tool that retrieves webpages and PDFs, the fetch events arrive in the same stream as Claude's text. A chat interface can use them to tell the user what is happening.

1. **Detect the call.** Watch for a `content_block_start` event whose block has `"type": "server_tool_use"` and `"name": "web_fetch"`. Store its `id`, for example `srvtoolu_xyz789`.
2. **Read the address.** The opening block is followed by a `content_block_delta` event whose delta is an `input_json_delta`. Its `partial_json` holds text like `{"url":"https://example.com/article"}`. Display that URL in the status line.
3. **Keep the status visible through the pause.** Once the URL has streamed, the stream pauses while the content is retrieved.
4. **Clear the status on the result.** Another `content_block_start` delivers a `web_fetch_tool_result` block. Compare its `tool_use_id` with the stored `id` to confirm which call finished.
5. **Inspect the payload.** On success, `content` is a `web_fetch_result` containing the `url` and a `document` block. For a text page, the document's `source` can have `"type": "text"`, `"media_type": "text/plain"` and the page text in `data`. On failure, `content` is a `web_fetch_tool_result_error` with an `error_code`.
6. **Go back to rendering text.** Claude's response picks up after the result.

Consider the size of fetched content before echoing it on screen. An average 10 kB webpage is roughly 2,500 tokens, a large 100 kB documentation page roughly 25,000, and a 500 kB research paper PDF roughly 125,000. PDF content is returned as base64-encoded data, so showing the URL alone is the simpler choice there.